A brand designer, Camille, reports that she cannot open her mockup projects, although a teammate created a design inside an artifact an hour ago. The support engineer sees two similar names in his settings export and is unsure which one applies.

The Compliance API endpoint `GET /v1/compliance/organizations/{organization_id}/settings` treats these as separate booleans. `claude_design_enabled` reports whether members can access the projects that they have in standalone Claude Design, and its admin setting is "Enable for your organization", for Claude Design. Designs that are artifacts fall under `artifact_type_design_enabled`, which reports whether members can create artifacts of Anthropic's built-in Design type ("Design", under "Artifact types"). If Camille's projects live in standalone Claude Design, the engineer reads `claude_design_enabled`. The teammate's artifact says nothing about that value.